Finish the form before giving the browser back: Anthropic tells users to click "submit" or remove sensitive details ahead of returning control or walking away. It also recommends the in-app sign-in form, whenever that appears, as the best way to enter a password because it is designed to keep credentials concealed. The advice exists because sites vary in how they are built, so the feature meant to hide password and card number fields from Claude in the Claude Duet browser may miss some.